Classification explanations are short statements of why a support ticket received its class, and Claude can give one for every ticket it classifies. They serve the support team in two ways: they help people trust the automation, and they help people adjust it when a change is needed. Many traditional machine learning models, by contrast, reveal little about how they reach a decision, so a need for explanations points toward Claude.